A graduate student in business was assembling a case on small software companies that get bought and then grow suddenly. He needed an example where the order of events was clear: how small the team began, who acquired it, and what came afterward.

Base44 is one such example, as told in the description of a Code w/ Claude 2026 session called "From one person to 80: Scaling a hypergrowth engineering org with Claude Code." By that account, Base44 started with one engineer and reached hyper-growth. Wix acquired it, it absorbed a wave of new engineers, and then it was "shipping faster than any reasonable hiring plan could carry." That last phrase is the description's own characterization, so the student should quote it and attribute it to the session description. The same description credits Claude Code with keeping the team moving.